A whole domain, meaning the root name plus everything beneath it, cannot be opened with one entry in a Claude Managed Agents (beta) environment on `limited` networking. Writing `example.com` admits that host alone, so `docs.example.com` stays closed. Writing `*.example.com` admits the subdomains and omits the root. Both strings are needed, each stripped of `https://`, port numbers and paths. They go in the `allowed_hosts` array, shown here as a Python SDK `networking` value:

```python
{
    "type": "limited",
    "allowed_hosts": ["*.example.com", "example.com"],
}
```